New naming rules at a music-lesson scheduling company call for retiring every old encryption key, including the one protecting the Claude workspace behind its practice-plan generator. The developer searches for a "replace key" option and finds none.

Customer-managed encryption keys (CMEK), which keep the key in the customer's key management service (KMS), allow no such swap. A workspace or organization can neither move to a different key nor go back to having none.

Because this product runs on Claude Platform, there is a route: create a new workspace with a different key, or with no key, and move the traffic to it. Claude Enterprise has no equivalent, and an organization there can't change keys or stop using CMEK. Before the old key is retired, the developer flags that deleting it in the KMS leaves Anthropic unable to recover the data it protects.